**`app:toggleReplTab`, `app:toggleDiffNoiseFilter` and `app:toggleDiffPreSession`**

These three Claude Code keybinding actions have no default key. `app:toggleReplTab` opens or closes the diff panel, `app:toggleDiffNoiseFilter` shows or hides test and generated files in it, and `app:toggleDiffPreSession` expands or collapses the changes from before this session. They reach only Claude Code's earlier diff panel, not the one drawn by the built-in `cc-plugin-diff` mod. `/diff` opens that earlier panel once you disable `cc-plugin-diff` in `/plugin`.